A product manager for a stargazing-guide app schedules a quarterly review of the conversation records that Anthropic writes to the company's own S3 bucket. A developer points out that most of the quarter would be gone by then.

The bucket is customer-owned storage for Enterprise Frontier Safeguards (EFS, in beta), which keeps a Claude workspace's Sealed Safety Data in your cloud account. Under the setup file's lifecycle rules, Transcripts and Safety Case summaries expire after 28 days, and their earlier versions are deleted 3 days later.

A review that relies on those two kinds of files has to happen within the 28 days. The short window doesn't apply to other Safety Case files, which expire after 2,555 days.